**Test plan: oversized requests to the Claude API**

Scope: a client wrapper that sends chat histories to Claude models of different generations. The context window is the space that holds the conversation history plus the new output Claude generates. The cases below cover each way a request can outgrow it.

| Case | Model | Request | Expected result |
|---|---|---|---|
| 1 | Any Claude model | Input alone is larger than the window | 400 `invalid_request_error`, "prompt is too long" |
| 2 | Claude 4.5 or newer | Input fits, input plus `max_tokens` does not, reply is short | Accepted; generation ends before the limit |
| 3 | Claude 4.5 or newer | Same sizes, reply runs to the limit | Accepted; `stop_reason: "model_context_window_exceeded"` |
| 4 | Older than Claude 4.5 | Input plus `max_tokens` exceeds the window, no beta header | Validation error |
| 5 | Older than Claude 4.5 | As case 4, with beta header `model-context-window-exceeded-2025-08-26` | Behaves like cases 2 and 3 |

**Notes for the test author.**

Run case 1 against every model in the suite. The result does not depend on the generation, and lowering `max_tokens` cannot fix it, since the input is already too big by itself.

Cases 2 and 3 differ only in how much the model writes. On Claude 4.5 and newer, the stop reason appears only when generation really reaches the window limit.

Case 5 confirms that the header opts an earlier model in to the stop reason behavior.

**Related coverage.** Add a long-conversation test with server-side compaction, which automatically summarizes earlier parts of the conversation on the server so that it can continue past the window limit. Compaction is in beta, so restrict this test to Claude 4.6 and later models and Claude Mythos Preview.